The owner of a small accounting software firm is about to let an AI agent work directly in the firm's systems, and he asks his technical lead a plain question: what could go wrong once this thing can actually act? Anthropic's page for its webinar "How Anthropic secures its agents," scheduled for January 20, 2027, gives a three-part answer. Giving an agent real access, it says, "means planning for three things: overreach, hijacking and misuse." The list is tied to real access, which is exactly the step the owner is about to take. His technical lead can use it as the outline of the plan: one part for the agent overreaching, one for the agent being hijacked, and one for the agent being misused.